**Matching Claude Code's starting mode to what you want unprompted**

To have Claude Code edit files and run everyday filesystem commands like `mv` and `mkdir` with no prompt, start sessions in `acceptEdits`. If only reads within your working directories and certain other actions should skip approval, use `default`, which you can also write as `manual`. For sessions where Claude Code should read and work out a plan, choose `plan`. All of these are values of `permissions.defaultMode`:

```json
{
  "permissions": {
    "defaultMode": "plan"
  }
}
```